**Q: Could Claude's computer use tool press the mouse button and release it as separate steps, or pause for a moment? I figured it only did whole clicks.**

Separate press and release commands came with `computer_20250124`, the updated computer use tool that Anthropic released on February 24, 2025. Its new command options included:

- `left_mouse_down` and `left_mouse_up`
- `wait`
- `hold_key`
- `scroll`
- `triple_click`

The first pair covers your press-and-release case, and `wait` covers the pause. This version was behind a beta header: requests using it required `computer-use-2025-01-24`. The bash and text editor versions released the same day, `bash_20250124` and `text_editor_20250124`, did not need a beta header.